A large task can be split into smaller pieces, and those pieces can run in parallel. Anthropic's Claude Cowork product guide describes this approach as a way to streamline work. The Claude Cowork capability that divides big tasks and runs the parts side by side is called sub-agents, and it appears in the guide's list of key capabilities.